To save setup time, an architect's software contractor runs a drawing-export agent on his own workstation. The machine has saved logins, shared folders, and dozens of programs, and the script that calls the Claude API runs on it too.

The computer toolset, in beta in the Claude Python and TypeScript SDKs, calls for isolation before a driver runs against anything but a throwaway machine. The driver is the class that operates the desktop. Screen content steers Claude's next action, so a page or notification can attempt to trigger something with real effects.

He should give each session a dedicated, minimal-privilege container or VM. It holds no credentials and has no host mounts, and only the applications the task needs are installed. The code that calls the API runs outside that container or VM. The SDK doesn't do this isolation for him; it falls to his driver and deployment.